Peak-hour traffic gave an event-planning app's developer an idea: when a long conference agenda stops partway during a live Claude API call, finish it overnight in bulk. Some of the moved requests fail.

Resumable Messages (beta, header `resumption-2026-10-08`) expects a turn to be resumed on the endpoint where it paused. A turn that moves between a Message Batch and `/v1/messages`, in either direction, might fail with the error `resumption_token_unusable`. Two parameters rule out the move to a batch entirely: a turn that sets `fallbacks` or `speed` (`Fallbacks` and `Speed` in C# and Go) can't go there.

The app should record the originating endpoint next to each resumption token. Agendas that paused live get their token sent to `/v1/messages`, and those that paused in a batch get theirs sent in a new batch. Choosing live or bulk processing happens before the turn starts.